**Can I put cache warm-up requests in a batch?**

*Experienced with the Claude API here. I've got many system prompts to prime, and I'd like to submit the `max_tokens: 0` calls together through Message Batches. Will that work?*

It won't: `max_tokens: 0` is rejected inside a Message Batches request. There are two reasons. Pre-warming, which loads a prefix into the prompt cache ahead of real traffic, exists to cut time-to-first-token, the wait before output begins, and that measure doesn't apply to batch processing. Also, cache entries have a limited lifetime, and one written while a batch is processing would probably expire before your follow-up request ran. Send the pre-warm calls as ordinary Messages API requests instead, at application startup or on a schedule.